A game studio's localization agent is on hold while the team investigates some odd translations. The lead plans to compare them next week with files from older sessions, some archived and some terminated, and assumes that the hold freezes those too.

It doesn't. On a self-hosted Claude Managed Agents server, a pause interrupts an agent's running sessions and refuses new work, but it gives no protection to the `/workspace` volumes of terminated, archived, and deleted sessions. Those sessions can lose their volumes at any time, whether or not the agent is paused.

The lead should save the older files now. Mounting each volume read-only and copying it with a tool that doesn't follow symbolic links, such as `tar`, does the job. The same order applies to any session the team still plans to archive: copy first, because archiving can't be undone.